# Design note: strict tools, server tools and Inference hooks

Strict tool use (`strict: true` on a tool definition in the Claude API) makes Claude's tool inputs follow a JSON Schema. An occasional call may still miss its schema or name a client tool absent from the request. These points describe what an agent that uses server tools, MCP tools or Inference hooks should allow for.

**Server tools.** A server tool marked strict executes only when the call to it matches. One tool stands apart: code execution is the exception, so a design shouldn't rely on this rule for it.

**Requests under Inference hooks.** Two behaviors apply where Inference hooks govern a request. First, a call that doesn't match can stop the response with `schema_enforcement_failed` in place of running server tools or MCP tools. Second, in a stream, a strict call is delivered whole at the end of the call. Requests with a JSON output format share that second behavior.

**Compaction and clearing.** An agent that depends on compaction at a token threshold or on tool result clearing should expect a possible pause. Once a call fails to match, either feature might stay idle until the next request.

**When to execute client tools.** For streamed responses, the agent should run tool calls only after seeing `message_stop` with a stop reason of `tool_use`. Any different stop, or an `error` event, means that the last call might be incomplete and that closed blocks aren't safe either.

| Situation | Possible behavior |
|---|---|
| Strict server tool other than code execution | Runs only on a matching call |
| Mismatch under Inference hooks | Can stop with `schema_enforcement_failed` |
| Streaming under Inference hooks | Whole call arrives at the end |